A hobbyist making a video room for his family's game nights can see relatives on screen but not himself, and he also wants a simple way to hang up.

The React example in the Zoom plugin (anthropics/knowledge-work-plugins) shows both for the Zoom Video SDK. To display the local user, it awaits `stream.startVideo()`, reads the user's ID from `client.getCurrentUserInfo()`, attaches that user's video at `VideoQuality.Video_360P`, and appends the returned element to the video container:

```typescript
await stream.startVideo();
const currentUser = client!.getCurrentUserInfo();
const element = await stream.attachVideo(currentUser.userId, VideoQuality.Video_360P);
videoContainerRef.current?.appendChild(element);
```

Starting the camera and placing its element on the page are separate steps. To exit, a Leave button calls `client.leave()`:

```typescript
<button onClick={() => client?.leave()}>Leave</button>
```

The video code runs in an effect that waits until the media stream exists.